Priya, a backend developer, often works late in a dim room. Her editor and terminal use dark backgrounds, but every time she switches to the Claude Console in her browser, the bright page makes her squint. She has been lowering her monitor brightness by hand and raising it again afterward.

The Claude Console has its own control for this. A user can change the Console's color mode, which is its appearance setting, from within their Console account. Priya can therefore adjust the look of the Console itself instead of her whole screen.

She logs in to her Console account and opens platform.claude.com/settings/general. On that page she finds Appearance, which offers System, Light, and Dark. Since she wants a darker look for night work, she selects Dark.